A robotics instructor runs Debian 12 on an arm64 computer and installed Claude Desktop by downloading the .deb file. A colleague with an x64 machine sends him a package command that lets Claude run commands locally, and he wonders whether it applies to his hardware.

It doesn't, because the packages differ by architecture. For local commands, Claude Cowork on Linux (beta) needs QEMU and supporting virtualization packages, which a direct .deb install leaves to the user. The x64 set is `qemu-system-x86 ovmf virtiofsd`. On arm64, the set is `qemu-system-arm qemu-efi-aarch64 virtiofsd` instead:

```
sudo apt install qemu-system-arm qemu-efi-aarch64 virtiofsd
```

Only `virtiofsd` appears in both lists. Installing Claude Desktop from Anthropic's apt repository would have pulled the packages in automatically. He also needs hardware virtualization (KVM) enabled, membership in the KVM group and a paid plan (Pro, Max, Ultra, Team or Enterprise).